**Q: Claude Code sandbox: can hosts that aren't on my allowlist just be blocked, with no prompt?**

Yes. The setting is `sandbox.network.strictAllowlist`, which Claude Code 2.1.219 added on July 24, 2026. It covers commands that run inside the sandbox: when such a command tries to reach a host that is not on the allowlist, Claude Code denies it and does not ask you first. That fits a setup where you have already decided which hosts are permitted and want every other host refused. Run `claude --version` to confirm that you have 2.1.219 or later.